The first `client.messages.create` call in the Claude Cookbook Wolfram Alpha recipe (Anthropic Python SDK, April 3, 2024) sends Claude a templated prompt rather than the bare question. The template asks Claude to use the Wolfram Alpha tool and not to reflect on the quality of the search results. The call sets `max_tokens=4096`, passes the `tools` list holding the `wolfram_alpha` definition, and uses `MODEL_NAME`, which is `"claude-haiku-5-5"`.

```python
prompt = f"""Here is a question: {user_message}. Please use the Wolfram Alpha tool to answer it. Do not reflect on the quality of the returned search results in your response."""
message = client.messages.create(
    model=MODEL_NAME,
    max_tokens=4096,
    tools=tools,
    messages=[{"role": "user", "content": prompt}],
)
```